One token per 3.5 characters, a 3% flag rate and 50 output tokens for each flagged message are three assumptions worth knowing before budgeting for moderation on the Claude API. Applied to a social media platform with 1B monthly posts of 100 characters (100B characters in total), they yield 28.6B tokens of input and 1.5B tokens of output. This scenario is the basis of Anthropic's content moderation cost estimate for Claude models. It assumes the batch processing prompt, so a developer should expect that actual spending might not match it.